Updating a financial model requires knowing which model is meant and what new information has arrived. Anthropic's anthropics/financial-services repository on GitHub covers this in its equity-research plugin with a simple fallback. A company ticker passed with the command is what Claude is told to use; without one, the instruction is to "ask the user which model to update and what changed." This rule belongs to the `model-update` slash command, whose argument hint is `[company ticker]` and whose purpose is to bring new data into a financial model.